The lift-status lookup for a ski resort's guest chat already runs in Go and returns "open" or "closed". What remains is handing that answer back to Claude so it can reply to the guest, and the developer has started assembling nested structs by hand.

Two helpers in the Anthropic Go SDK cover this step of a manual tool use loop. `anthropic.NewToolResultBlock(id, content, isError)` builds a `tool_result` block, the content block that carries a tool's output. Its first argument is the `tool_use_id`, found in `block.ID` of Claude's tool call. `anthropic.NewUserMessage(blocks...)` then wraps the results as a user turn.

```go
toolResults = append(toolResults,
    anthropic.NewToolResultBlock(block.ID, "open", false))

// after all tool calls are handled
messages = append(messages, anthropic.NewUserMessage(toolResults...))
```

Because `NewUserMessage` is variadic, all results travel in one turn. If `toolResults` is empty, which is rare, the loop should break rather than send an empty user message.